**Q: I'm new to administering our Claude API organization. One of our service accounts should no longer be tied to a certain workspace. How do I take that workspace off it?**

Call Remove Workspace From Service Account, which appears in the beta part of the Claude API reference. It is a DELETE request, and the path holds two IDs: first the service account's, then the workspace's.

```
DELETE /v1/organizations/service_accounts/{service_account_id}/workspaces/{workspace_id}
```

Check your credentials before sending it. The endpoint does not accept Admin API keys. It needs an OAuth access token with the `org:admin` scope, which can come from `ant auth login --scope org:admin` or from a workload identity federation rule.